The server-side event queue of a Claude Managed Agents session holds user events and processes them in order. Thanks to it, `client.beta.sessions.events.send()` needs no prior response and no particular session status. Two states restrict what may be sent: `stop_reason: requires_action`, when a call is waiting on the client, and `budget_reached`, when the session is paused at its budget. Both accept only settle events, such as tool results and confirmations. With async tools, a session waiting on the client usually takes a `user.message` as well.